**Decision guide: reuse a linked workspace or create a new one for EFS**

Setting up a customer's own bucket and key for Enterprise Frontier Safeguards (EFS) on Claude Platform means configuring a bucket, a key and a linked workspace. A linked workspace is a workspace tied to one customer's user profile. When the customer already has one, the platform has to decide whether it can fill that third slot or whether a new one is needed.

**Is the workspace on Legacy zero data retention (Legacy ZDR)?** EFS cannot be turned on for it. Create a new linked workspace for the customer and move their traffic to it.

**Is it off Legacy ZDR?** Reuse it. Turn on EFS through the Admin API, using a credential that can attach storage. First check what turning on EFS changes and, if the workspace carries traffic, when and where Access Transparency turns on. Then send one request that attaches the bucket and turns off Anthropic Human Review. In that request, `transcripts_storage` names the same bucket as `safeguards_storage`. The Java and PHP SDKs spell these `transcriptsStorage` and `safeguardsStorage`; the C# and Go SDKs spell them `TranscriptsStorage` and `SafeguardsStorage`.

**Did that request return `baa_confirmation_required`?** Create a new linked workspace in the Claude Console instead.

**Does the customer use a key?** Attach it in the same request as the bucket or in a later one. Whichever you choose, send nothing through the workspace until the key is attached. Test requests count.

| Situation | Workspace to use |
|---|---|
| On Legacy ZDR | New linked workspace, with traffic moved to it |
| Attach request returns `baa_confirmation_required` | New linked workspace created in the Claude Console |
| Neither applies | The existing linked workspace |